**I've always hand-picked the block that gets the prompt cache marker in my Claude requests. Is there any way to have the API place it?**

There is. Set `"cache_control"` at the top level of the Claude Messages API request body, beside `model` and `messages`, and the marker is automatically placed on the last cacheable block. This is an alternative to attaching it to a specific block yourself.

```json
{
  "model": "claude-opus-5-6",
  "max_tokens": 16000,
  "cache_control": {"type": "ephemeral"},
  "system": [{"type": "text", "text": "<large shared prompt...>"}],
  "messages": [{"role": "user", "content": "Summarize the key points"}]
}
```

Manual placement remains available: you put `cache_control` on the last block of the stable prefix, the part of the prompt that repeats across requests. Check either approach with `usage.cache_creation_input_tokens` and `usage.cache_read_input_tokens` in the response.